# Three questions that point to batch processing with Claude

Is the number of requests large? Does the cost of running them matter? Can the answers arrive later without anyone waiting on them? When a developer using Claude answers yes to all three, calling the Messages API once per item for an instant reply is not the economical route. Submitting the requests together for asynchronous processing costs 50 percent less and delivers higher throughput. On Claude Platform, this pattern is called batch processing, and the Message Batches API implements it.